**The `name` attribute of a `managedMcpServers` entry**

In Claude Desktop on 3P (third-party), `managedMcpServers` is the managed-configuration key that lists the MCP servers an organization pushes to its users. Every entry requires `name`, a string that must be unique. Editing that string has side effects for each user: their on/off choice, their tool permissions and their device sign-in are all reset. A server someone had switched off can be on again afterward, and a tool they had blocked is no longer blocked.